`@claude review` is the pull request comment that requests a review from Claude Code's Code Review feature. It can start nothing when Code Review isn't turned on for the repository. The fix is to ask an Owner or a Claude Ship admin to add the repository. One exception applies: if a Claude Approvals policy reads Claude's review, a new comment that contains only `@claude review` can still start a review.